Rather than touch a Google Cloud KMS key that has been around for a year, an engineer on a beekeeping logbook app is about to build a duplicate just for Claude. She worries that editing the original will wipe the tags her colleagues rely on to find it.

She can reuse the original as her customer-managed encryption key (CMEK). What it needs first is the organization label, `anthropic-org-<ORGANIZATION_UUID>` set to `true`, since verification fails without it. A single gcloud CLI command adds that label and preserves every label already on the key:

```bash
gcloud kms keys update <your-key-name> \
  --project=<your-project-id> \
  --location=<region> \
  --keyring=<your-keyring-name> \
  --update-labels=anthropic-org-<ORGANIZATION_UUID>=true
```

For `<ORGANIZATION_UUID>` she substitutes her Anthropic organization ID in lowercase. The remaining four placeholders identify the key: its name, Google Cloud project, location and key ring.